**Worked Example: Mapping a New Ultipa Instance to Tool Names**

The Ultipa plugin for Claude is a Model Context Protocol (MCP) server, meaning it exposes named tools that Claude can call. It supports Ultipa Cloud as well as any self-managed Ultipa GQLDB instance. The example below follows one instance through its life and matches each step to a tool that the server provides.

**Step 1: Survey the options.** Before anything is created, `list_regions` and `list_instance_sizes` match questions about where an instance can go and how large it can be. For the newest version, there is `get_latest_version`. Existing instances are covered by `list_instances`.

**Step 2: Create it.** The tool for this step is `create_instance`. Its companion, `wait_for_instance_status`, matches the need to wait until the instance reaches a given status.

**Step 3: Inspect it.** Looking up the single instance corresponds to `get_instance`, and its credentials correspond to `get_instance_credentials`.

**Step 4: Operate it.** Day-to-day changes map to `rename_instance`, `pause_instance`, `resume_instance`, and `restart_instance`. Moving to another version maps to `upgrade_version`.

**Step 5: Remove it.** The instance is deleted with `delete_instance`, and `list_deleted_instances` is the lookup tool for instances that have been deleted.

Across the five steps, the lookup tools carry `list_` or `get_` prefixes, while the operating tools start with action words such as create, rename, pause, resume, restart, upgrade, delete, and wait.